**Which permission rule wins in Claude Code**

When several permission rules match one tool call, blocking beats prompting, and prompting beats running without approval. How narrowly each rule is written plays no part. Claude Code checks the rules that prevent use of a tool first, and those are called deny rules. Next come the ones that request confirmation, known as ask rules. Last are allow rules, which skip manual approval. Whichever matches first in that sequence settles the call.